When a developer wants an AI coding agent to build an API, the order of the request matters. Leading with the overall objective, such as "Build a REST API for user management," and only afterward naming the particular endpoints and requirements works better than blending goal and detail together. This goal-first, details-second structure is one of the prompting habits Anthropic recommends for tools like Claude Code in "How to scale agentic coding across your engineering organization."